**Q: Has someone already built a Slack version of the research analyst from the Chat SDK × Claude Managed Agents quickstart? I'd love not to port it myself.**

That port exists as `vercel-labs/cma-chat-sdk` on GitHub, the same analyst on Slack, packaged as a template you can deploy with Vercel. The deploy flow helps you create a Slack app and a Redis store. It then asks for three values: `ANTHROPIC_API_KEY`, `CLAUDE_AGENT_ID` and `CLAUDE_ENVIRONMENT_ID`. You can get them from the Claude Console, or, for the last two (the agent ID and the environment ID), run the template's setup script.